**I paused an agent deployment and started it up again later, but I can't find a `platform_agent_deployment_resumed` event in the compliance feed. Is resuming just not logged?**

Resuming is logged, under a different name. In the Claude API's compliance feed, `GET /v1/compliance/activities`, the type for resuming an agent deployment on the API platform is `platform_agent_deployment_unpaused`, and its object is `PlatformAgentDeploymentUnpaused`. The pause itself is recorded as `platform_agent_deployment_paused`, with the object `PlatformAgentDeploymentPaused`. Change your search from "resumed" to "unpaused" to match the type name. Both activities carry a required `deployment_id` such as "depl_01HX...", which lets you line up the pause and the resume of the same deployment.